Export and import is the method in Claude Desktop on third-party (3P) in which a user saves their data to a zip file on the old device and loads it on the new one. It is the right choice in two cases. The first is a new device with a different OS user name or home-directory path, because an administrator's folder copy needs the same user name and path. The second is a user who already works on the new device: an import adds to the data there and replaces nothing, while a copy replaces it.